A technology reporter is drafting a timeline of AI coding tools and needs to mark when models first became able to carry a job through several steps. She wants a practitioner's date for it.

Silas Alberti, SVP of Research at Cognition, offers one from his work on Devin, the company's autonomous AI software engineer. His team has run nearly every Claude generation since the start, and he traces the first real jump to Claude 3.6 Sonnet in late 2024. It was the first model that could reliably chain tools, using one after another, and hold a multi-step task. The effect showed up in Cognition's own habits: when the team plugged Claude 3.6 Sonnet into Devin, internal usage tripled. For her timeline, the reporter can record that date and figure as Cognition's experience, as told in a claude.com article of July 10, 2026.